The NIH/FDA clinical trial protocol template in the clinical-trial-protocol skill, part of Anthropic's anthropics/healthcare repository, separates causality assessment from reporting. A clinician's judgment of how an adverse event relates to the study intervention, whether a drug, biologic or device, belongs to the documentation process. It is not a factor in determining what is or is not reported in the study. The template adds that if there is any doubt as to whether a clinical observation is an adverse event, the event should be reported.